Not every Claude Enterprise customer is billed for consumption at API rates. A group of organizations remains on an older structure where usage is capped seat by seat. That structure is called the seat-based Enterprise plan, and its seats are named Standard and Premium. It differs from the usage-based model that Enterprise currently uses, and organizations on it have to leave it no later than their next contract renewal.